**Attach conditions for Claude Tag access bundles**

Attach conditions are a feature for access bundles in Claude Tag settings, listed as an addition in the Claude Code 2.1.275 changelog. They let an Owner extend where a bundle applies. With them, a bundle can also apply in channels with guests or in Slack Connect channels, and not just in member-only channels.